**No Video Data in Zoom RTMS**

No Video Data, an entry in the Zoom Plugin for Claude's RTMS troubleshooting guide, lists four causes of missing video in Zoom RTMS: a wrong `media_type` bitmask, which must include VIDEO (2); no video enabled; the wrong codec for the frame rate; and individual video mode enabled without a participant subscription being sent. Any frame rate above 5 fps requires H.264, which is `codec: 7`. In the example, resolution 2 is HD.

```javascript
video: {
  codec: 7,        // H.264
  resolution: 2,   // HD
  fps: 25          // > 5 requires H.264
}
```